**Q: I've assumed that language models missing details in the middle of long prompts is just a random glitch. Is that wrong?**

That assumption is mistaken. The tendency of large language models to miss mid-context information is structural, not a quirk. Transformer attention patterns naturally weight the edges of the context window more heavily, meaning the beginning and the end of the text the model is working with. Material in the middle receives less weight, so it is more likely to be overlooked. Because the pattern comes from how attention is distributed, you can plan around it. When writing a long prompt for Claude, put the most important instructions at the beginning and end, and don't count on everything in between getting equal weight.